# Four assumptions about Claude API costs, checked against Anthropic's measurements

**"Every setting worth tuning lowers the bill."** Three levers saved nothing. Fast mode charges twice the standard token prices for up to 2.5x higher output tokens per second, with quality unchanged. An advisor, a second model paired with the working model, cost about 2.1 times the model alone on a coding benchmark. Raising `max_tokens`, the output cap, to 64,000 brought no saving, though cost per solved task did not rise; it solved up to 57 points more tasks on one coding benchmark and no more on another.

**"A newer model is always cheaper and better."** Tested upgrades cost up to 40% less on typical workloads and up to 87% less per solved task on a coding benchmark, with neutral latency. Two upgrades cost more in some tests. SWE-bench Pro and Terminal-Bench 3 showed no quality loss and most upgrades gained, but Claude Fable 5.2 scored lower on one research benchmark.

**"Cheaper means less accurate."** On a data task of 25 questions, handling the data files through code execution cost 92% less with prompt caching off, ran faster, and answered 25 of 25 correctly instead of 7.

**"An automated search will find something."** Anthropic ran two searches on tau2-bench retail with earlier models. The one that started from the lower-cost model at its default effort adopted nothing. The one that started from Claude Opus 5 reached Claude Sonnet 5 at `low` effort, 61% cheaper and within 2 points. That result held its preset pass-rate band by a fraction of a task and missed the stricter floor the search used for its own verdicts.